The competitive-brief skill in Anthropic's Marketing plugin has one required input: the name of at least one competitor to analyze, and it accepts several. Context about the user's own company or product is optional but recommended. That context consists of what the user sells and to whom, the user's positioning or value proposition, and the key differentiators the user wants to highlight.